**Textbook passage: references and coordinates in the browser use tool**

A webpage can be addressed through its structure or through its pixels, and the browser use tool in the Messages API (`browser_toolset_20260801`) supports both. It is a client toolset: Claude requests actions, and the application's own code, the executor, performs them in a browser that the application runs. The tool is stable on the Claude API and isn't currently available in Claude Managed Agents.

A reference is a label for one element. `read_page` attaches one, such as `[ref_2]`, to each element that it returns. `find` produces the same tagged format from a natural-language `query`, for example `"search field"`, and returns no more than 20 matches. A coordinate is a position in the viewport.

Three target shapes follow from this distinction:

| Shape | Holds | Members |
| --- | --- | --- |
| `Target` | coordinate or reference | `left_click`, `right_click`, `middle_click`, `double_click`, `triple_click`, `hover` |
| `CoordinateTarget` | coordinate only | `left_click_drag`, `left_mouse_down`, `left_mouse_up`, `mouse_move`, `scroll` |
| `RefTarget` | reference only | `scroll_to`, `form_input`, `file_upload` (disabled by default) |

Pointer movement shows the split. `hover` rests the pointer on an element or a coordinate without clicking, whereas `mouse_move` understands coordinates alone.

Scrolling divides even more cleanly. `scroll_to` needs a reference and brings that element into view. `scroll` needs a viewport coordinate and a `scroll_direction` of `"up"`, `"down"`, `"left"`, or `"right"`. Its optional `scroll_amount` is a count of scroll-wheel notches between 1 and 10, with 3 used when it is absent.

The API tells Claude about input bounds but doesn't enforce them, so the executor validates each input, including coordinates against its viewport.